**Q: Our plugin marketplace lives in a GitLab repo. I thought Claude only took GitHub. Are we stuck?**

GitHub isn't the only option. Claude can add a plugin marketplace from repositories on github.com and from public repositories on gitlab.com and bitbucket.org, so a public gitlab.com repository works.

Go to Customize > Plugins, click "Add," select "Add marketplace," and choose Add from a repository. Enter the repository URL. For GitHub you can use the shorter `owner/repo` form instead.

If your organization limits which marketplaces can be added, Claude refuses any repository that isn't allowed. In that case, ask an Owner which sources are permitted. Install plugins only from sources you trust.